Merge queues, stacked pull requests, merge protections and Mergify configuration can all be handled from the terminal through one set of skills. The same set reaches Test Insights, the area concerned with flaky tests and quarantine. These skills are written for the Mergify CLI, Mergify's command-line interface, and they come packaged as the Mergify plugin in the Claude marketplace.